A backend developer has blocked Claude from reading a folder of generated files. Later she asks Claude to add one small new file in that folder, and the change is refused even though nothing exists there yet.

Claude Code's Edit tool is doing what it was designed to do. Edit performs exact string replacement: it takes an `old_string` and a `new_string` and swaps the first for the second. An edit applies only after three checks pass, namely read-before-edit, match, and uniqueness.

One check comes before all three. If the path is covered by a `Read` deny rule, which is a permission rule that forbids reading it, Edit refuses the path outright. That refusal includes creating a new file at that location, so her `Read` deny rule also stops the new file.